A technology consultant, Devon, advises three clients: a solo financial advisor, an enterprise RIA firm and a broker-dealer. Each has asked whether there is a way to reach client records from Claude, and Devon needs to know who the available option is meant for.

The Wealthbox connector in the Claude marketplace names its audience directly. Its listing says it is "Built for financial advisors, enterprise RIA firms, and broker-dealers already running client relationships in Wealthbox." All three of Devon's clients match one of those categories, but the word "already" sets a condition: the connector is for firms whose client relationships live in Wealthbox, a CRM (customer relationship management system) for financial advisors and wealth management firms.

Devon's first step is therefore to ask each client which CRM it uses. Those running on Wealthbox are the ones the connector is built for.